**Questions and answers on `.claude/commands/link-review.md` in anthropics/claude-cookbooks**

*What kinds of link problems is Claude asked to find?*
The command names four link quality checks. Claude is to look for links that might be broken or malformed, for outdated links to deprecated resources or old documentation, for links to suspicious or potentially harmful sites, and for departures from link best practices.

*Does Anthropic material get separate treatment?*
Yes, the command adds four checks for it. GitHub links should use the correct repository paths, and API documentation links should be current. Links to Claude documentation should lead to the latest versions. Model documentation should reference current models, not deprecated ones.

*How are the findings graded?*
The command asks for a clear summary in three categories. A ❌ goes to broken or problematic links that must be fixed. A ⚠️ goes to links that might need attention, and the example given is HTTP used instead of HTTPS. A ✅ goes to links that are valid and well-formed. The wording separates the two problem categories: one "must be fixed" and the other "might need attention."

*What happens when nothing is wrong?*
If all links look good, the command calls for a brief confirmation.

*Which tools does the command allow?*
Its frontmatter, the settings block at the top of the file, lists three commands of the GitHub CLI (`gh`) and nothing else:

```
allowed-tools: Bash(gh pr comment:*),Bash(gh pr diff:*),Bash(gh pr view:*)
```